Picture a release that relocates reference text out of an agent's system prompt while users are mid-conversation on the Claude API. If all traffic switches at once, each open conversation pays a single cold cache miss. Where the preserved-thinking check (which binds thinking blocks to their conversation) is enforced, those conversations are also refused until the thinking blocks are dropped. Tool list changes behave the same way. The safe rollout versions by conversation: existing ones continue with their saved `system` and `tools` bytes, and fresh ones start on the updated bytes.